**Outputs and inputs in a Claude Approvals classifier**

Claude Approvals (public beta, Team and Enterprise plans) decides who has to approve a pull request from rules in `.claude/approvals.yml`. A custom classifier is a question that a Claude model answers about the change, defined in `.claude/classifiers/<name>/def.yml`. Two optional maps in that file connect it to rules: `outputs`, the answers it can give, and `inputs`, the values a rule can set for a run.

Every output has a `type`, which determines what else it needs and how a condition can compare it:

| `type` | Requires | Operators |
| :- | :- | :- |
| `criteria` | `values`, a list of words | `=` and `!=` only |
| `ordinal` | `values`, least first | All six |
| `numeric` | Whole-number `min` and `max` | All six |

Output names and values use lower-case letters, digits, and `_`. The name `severity` is not allowed for an output. Five words can't be values: `true`, `false`, `error`, `incomplete`, and `complete`. The words `"yes"` and `"no"` are allowed in quotes.

An input needs a `default` plus either `values` or a `min` and `max`:

```yaml
inputs:
  rigor: { values: [quick, thorough], merge: right, default: quick }
outputs:
  risk: { type: ordinal, values: [low, medium, high] }
```

A rule sets the input in parentheses, as in `repo/change_risk(rigor=thorough)`, and the prompt should explain what each value changes.

Several rules can ask for different values on one pull request, and `merge` settles that. With `left` or `right`, one run uses the word that stands earlier or later in `values`. With `min` or `max`, one run uses the smaller or larger number. With `list`, one run receives every word requested. Without `merge`, each value gets its own billed run.